A support lead, Marguerite, wants a list of Linear tasks that nobody owns and that are still unfinished.

Filters in the Linear GraphQL API wrap each field in a comparator, written `{ field: { op: value } }`. The linear-api skill's reference in Anthropic's claude-tag-plugins repository groups the comparators by field type. `eq`/`neq`, `in`/`nin` and `null` work on all types. `lt`, `lte`, `gt` and `gte` apply to numbers and dates. Strings accept `contains`/`notContains`, `containsIgnoreCase` and `startsWith`/`endsWith`.

Two comparators cover Marguerite's need:

```graphql
{ assignee: { null: true } }
{ state: { type: { nin: ["completed","canceled"] } } }
```

The first matches unassigned issues, and the second excludes completed and canceled ones. To narrow by date, she could add `{ createdAt: { gt: "2025-01-01" } }`.